Cowork and Claude Code are agentic surfaces, meaning places where Claude takes many steps on its own. They do more work behind the scenes than a single chat exchange does. On Claude Enterprise, where consumption is measured in tokens (small chunks of text that Claude counts while reading and writing), these two surfaces therefore tend to consume more per task than chat.